Drawing accurate answers from a company's entire knowledge base, matching its tone of voice and following its policies and procedures, acting for customers on tasks such as refunds and account changes, and supplying AI-generated analytics across the support operation: these four capabilities carry the labels Knowledge, Behavior, Actions and Insights. Anthropic's case study on Intercom groups them as the "four pillars" of high-quality AI support, around which Intercom integrated Claude into its Fin agent.